# Go/no-go gates for a Docker Compose maintenance window

Each gate below has a pass condition. Clear them in order when you upgrade self-hosted Claude Managed Agents on Docker Compose to 0.20.0, and don't start the database backup until the last one passes.

**Gate 1: the Compose terminal is clean.** Run this command:

```bash
unset ANTHROPIC_BASE_URL ANTHROPIC_API_KEY ANTHROPIC_AUTH_TOKEN
```

Any of these variables left set is passed by Compose to your server, which then uses it for model calls.

**Gate 2: Compose sees the whole stack.** If you use extra Compose files, `COMPOSE_FILE` names every file, including `docker-compose.yml` and any `docker-compose.override.yml`:

```bash
export COMPOSE_FILE=docker-compose.yml:docker-compose.egress.yml
```

A stack with a custom project name also has it exported as `COMPOSE_PROJECT_NAME`.

**Gate 3: nothing is running.** Clients have stopped sending messages. In a second terminal that points to your server, `ant beta:sessions list --status running` shows no running session. Interrupt the agent of any session that doesn't finish.

**Gate 4: outside workers are done.** This gate applies only if you run workers outside the stack. Each of their sessions is stopped gracefully, through requests to your own server rather than `api.anthropic.com`. The gate passes when no work item is `stopping`.

**Gate 5: idle sandboxes have had time to save.** They need it for their memory store files. Read `CMA_SANDBOX_MAX_IDLE` in the old `.env` and wait 1 minute longer than that. With the default, the total is 2 minutes.

**Gate 6: only the sandboxes are down.** In the first terminal, from the old Compose directory, run `docker compose stop sandbox`, adding `cma-egress` if you use the egress gateway. Everything else stays up, since the backup reads from the stack's database.